Fallback credit, a Claude Platform beta that reprices cached tokens when a refused request is retried on another model, is not a refund. It does not pay back the cost of the refusal, nor the cost of server tools that ran before the refusal happened. If the refused request produced a partial response and you send it back on the retry, that partial response is billed as normal input.